**Q: A junior left me an Excel model that I don't trust. I have the financial-analysis plugin from Claude for Financial Services, so I assume I type `/audit-xls` to check it?**

The skill is named audit-xls, but its slash command is different: type `/debug-model`. In the financial-analysis plugin of Anthropic's Claude for Financial Services repository, audit-xls audits an Excel model through formula tracing, hardcode detection and balance checks.

If the trouble is messy data rather than model logic, the relevant skill is clean-data-xls, which normalizes and cleans tabular data in Excel. That one has no slash command. Like other skills in the repository, it is a method that Claude draws on automatically when it is relevant.